Regulators change priorities, so the fact that one company escaped consequences offers no guarantee for the next. For that reason a skill in Anthropic's `claude-for-legal` repository says "Don't overweight precedent" when looking at similar moves by other companies. Where the other company came to harm, the assessment examines how its situation differed and whether the lesson carries over; where nothing bad followed, the example is helpful but does not decide the matter. This guidance governs the precedent part of feature-risk-assessment in the Product Counsel plugin (`product-legal`).